**Where do Claude web search settings go, and is it the same for Managed Agents?**

*We call the Messages API today and are trying Claude Managed Agents. Do I switch on web search the same way in both?*

No, the two products differ. With the Messages API you opt in per request: put a tool named `web_search` in the `tools` array. Options such as `max_uses`, the domain lists and `user_location` belong on that tool entry. In Python:

```python
tools=[{"type": "web_search_20250305", "name": "web_search", "max_uses": 5}]
```

Claude Managed Agents starts from the opposite default. Web search is already on as part of the agent toolset, so there is nothing to enable. That form of the tool comes without `max_uses`, `citations` or `cache_control`, so don't plan on carrying those over.